The line `Authorization: Bearer <REDACTED>` in a printed HTTP request does not mean that a placeholder was sent to the Claude API. It marks the spot where the `ant` command-line tool masked the API key before displaying the request. This masking is part of how the `--debug` flag works: the flag prints a command's request and response, headers and body included, to stderr while keeping API keys out of the printout.

```bash
ant --debug beta:agents list
```